To learn what a costly or uncertain speed change adds, a Claude API workload is run with the cost-free, quality-neutral kept changes on and that single extra change beside them. This repeats for each trade (kept, but costing quality or money) and each still-favorable "can't tell" change. Two more runs frame the comparison: nothing on, and the cost-free set alone. Each model, effort and thinking configuration that advanced gets the full series, and one table holds the numbers. These sets are the combinations of a measured latency search.